**Q: My SEP changes an MCP process rather than the protocol. Does it have to wait for the next spec release? What about extensions?**

It does not wait for the specification to be published. Process and Informational SEPs (two types of Model Context Protocol proposal) take effect once they are accepted and implemented, independently of specification publication.

They are still bound by the Core Maintainer review window, which applies to all SEP types. That window opens 6 months before a specification release and closes at soft freeze, 2.5 months before the release, and formal reviews happen at regular Core Maintainer meetings within it. MCP extensions follow their own publication lifecycle.